For a "most-read conversations" widget on a law-school library's intranet, a developer counts how often staff open Claude chats. One afternoon has plenty of chat messages but zero opens, so he files a bug saying that his importer dropped events.

The importer may be fine. It reads the Activity Feed of the Compliance API on Claude Platform, where the `claude_*_viewed` activity types, such as `claude_chat_viewed`, follow each app's loading pattern. A period with chat messages and no `claude_chat_viewed` activities does not on its own indicate missing data.

Activity volume is therefore not a completeness check. To learn whether the importer lost anything, he should confirm that the traversal paged until `has_more` was `false`. He should also rely on the overlap or reconciliation pass used with window polling, the pattern that fetches time ranges bounded by `created_at.gte` and `created_at.lt`.